**Q: I've run Amazon campaigns for years, and my reported sales by ad product don't line up with my totals. Which skill in the Amazon Ads Optimizer – Automations.app plugin deals with that?**

Use `amazon-ads-attribution-qa`. In the Claude marketplace listing for Amazon Ads Optimizer – Automations.app, this skill's job is to reconcile the sales and purchases that Amazon Ads reports. The reconciliation runs across three things: ad products, totals and attribution definitions.

That matches your situation, since comparing per-product figures with totals is within its stated scope. Calculating ACoS, ROAS and contribution-based targets is listed under a different skill in the same plugin, `amazon-ads-acos-roas`.